**I've run plenty of negotiations, and advice usually falls apart at sequencing and stalemates. How does the Tactician review claim to deal with the order of steps, a side that won't budge, and handing off to an expert?**

The Claude marketplace listing for What If the Tactician Built This, a plugin by Lex from SigmaStudioz, addresses all three in describing the review given when a user asks to have the Tactician take a look. On ordering, the listing says reversible steps come first and the risky step is rehearsed. For a stalemate, it promises "the loop changed when a party will not move." On handoff, the listing says the review lays out the exact execution and marks the point where a specialist takes over.